**Unchecked User prompts, but a running Cowork cloud session still sends them**

*Q: I cleared a Content capture box and saved. A colleague's cloud Cowork session is still exporting that content to our OpenTelemetry collector. Shouldn't saving be instant?*

It isn't instant for work already under way. A chat or a Cowork cloud session that already started picks up a later save of the **Content capture** checkboxes only after it next stops running. While it stays in use, the save doesn't reach it.

Once it has stopped, it carries only content that your saved selection still includes. The checkbox you cleared then removes that content, and selecting that checkbox again later brings the content back for the same session or chat.